Zapier for Sales is a plugin listed on the Claude marketplace. Its job is working leads and deals inside a sales team's CRM (customer relationship management system), and it reaches those systems through Zapier. The listing names seven CRMs that it covers: Follow Up Boss, Pipedrive, Salesforce, HubSpot, Close, Zoho CRM and LeadConnector. The listing page carries an "Add to Claude" button.